`*.example.com` is an invalid entry in the domain filters (`allowed_domains` and `blocked_domains`) of Claude API server tools, and so is `ex*.com`. Both place the wildcard `*` in the domain itself, which is not allowed. The wildcard belongs only in the path after the domain, as in the valid entries `example.com/*` and `example.com/*/articles`. An invalid domain format causes the request to be rejected at request time with a 400 `invalid_request_error`.